After a streaming request to Claude has been opened in Rust, the program needs a way to pull events out until none remain. The Claude API Rust SDK handles this with an asynchronous loop whose body runs once per event, and the method driving it is `try_next()`:

```rust
while let Some(event) = stream.try_next().await? {
    // work with `event`
}
```

In this snippet `stream` comes from `client.messages().create_stream(params).accumulate().await?`. The body typically checks `event.text_delta()` for new text. Code that follows the loop can call `stream.final_message().await?` for the complete message.